Pushing a buffer of PCM audio into a Zoom Video SDK session on Windows requires a `char*` pointer to the data, an `unsigned int` byte count and an `int` sample rate fixed at 32000. The result is a `ZoomVideoSDKErrors` code. In the Zoom plugin's "Send Raw Audio" example, where `SAMPLE_RATE` is 32000, the call looks like this:

```cpp
ZoomVideoSDKErrors err = m_sender->send(
    buffer,
    BYTES_PER_CHUNK,
    SAMPLE_RATE
);
```

The method is `send(char* data, unsigned int length, int sampleRate)` on `IZoomVideoSDKAudioSender`.